Picture a product launch and a website redesign that each have a Slack channel, where Claude should follow separate instructions. As more projects start, someone would have to enter those instructions manually for each new channel. Software can do that job and can later audit the result. The Slack teammate that replies in a thread after being mentioned is Claude Tag, and the interface that lets internal systems configure its channels is the Claude Tag API (beta, for Claude Enterprise organizations only).